Every month another AI tool lands on a head of engineering's desk, and she has no consistent way to decide which ones deserve a company-wide rollout.

Money Forward, the Japanese financial software company, handled this with a dedicated program. It launched MEPAR, short for Money Forward Engineering Productivity AI Research, with the mission of ensuring that every engineer gets a productivity boost.

Anthropic's Claude Code case study describes the evaluation process built within MEPAR. The team ran trials of tools with small groups of engineers. For each trial it created a public channel where members exchanged thoughts and shared how they were using the tool. Only tools that received strong feedback were rolled out. Claude Code was chosen through this process, so the decision rested on what trial engineers reported from using it.